A technical lead at a webinar production firm is sketching an automated participant. It should run on a server with no screen, join a live video session, record it and turn the speech into text as people talk. Before he assigns anyone, he wants to know whether one library covers all of that and which language his team would write in.

According to the `video-sdk/linux` skill in the Zoom plugin (part of Anthropic's knowledge-work-plugins repository), the Zoom Video SDK for Linux is a C++ library. The skill says it enables headless video conferencing bots, raw media capture and injection, cloud recording, live streaming and real-time transcription. His screenless participant is the headless bot on that list, and recording and transcription are both on it too. The work goes to an engineer who writes C++.